An accountant helping with a peer benchmarking sheet sees error codes wherever a company has a zero in the bottom of a ratio, and meaningless results where the figure is negative. He wants formulas that cope with both.

Anthropic's financial-services GitHub repository includes the comps-analysis skill, whose formula reference gives Excel patterns for financial calculations in a comparable company analysis:

```excel
=B7/C7                   // Simple ratio (Margin)
=IF(B7>0, C7/B7, "N/A")  // Conditional calculation
=IFERROR(C7/D7, 0)       // Handle divide by zero
```

The first line is a plain ratio, as used for a margin. The second is a conditional calculation that divides C7 by B7 only when B7 is greater than zero and otherwise shows "N/A". The third handles division by zero by returning 0 in place of the error. The skill's output checklist expects formula auditing to show no #DIV/0!, #REF! or #N/A errors before delivery.